The help desk at a publishing house received questions from editors who opened Claude Desktop and saw an offer to bring in their earlier sessions. Carlos, the administrator of the third-party (3P) deployment, had turned importing on but planned to walk people through it himself, without the app prompting them.

The offer is the import prompt. Claude Desktop v18.57950.1 (2026-12-08) changed it to show by default when two conditions hold: `claudeAiImport.enabled` is on, and Claude finds earlier sessions on the device. The editors who saw it met both conditions. To keep the prompt off, Carlos sets `claudeAiImport.bannerBehavior` to `off`. That is a separate key from `claudeAiImport.enabled`, and it is the one that the release note named for keeping the prompt from showing.